The computer use and browser use tools are exceptions in the Claude API's `inline-tools-2026-09-15` beta, which otherwise lets a `role: "system"` message carry a full tool definition. During the beta, neither tool can be defined in a message. Declare them in the request's `tools` array, and add them to the conversation by reference when they are needed.